The Computer Use Demo and the Browser Use Demo are two projects in the anthropics/claude-quickstarts repository that serve as minimal containerized starting points. The Computer Use Demo combines Docker with an X11 desktop. The Browser Use Demo combines Docker with Playwright and is browser-only. The README of the computer-use-best-practices quickstart, which targets macOS only and runs without Docker, points to both for developers who want a container instead.